**Addressing the agent as "you"**

"You will analyze..." is the recommended way to phrase an instruction in an agent's system prompt, along with "You are responsible for..." and "Your process should...". Third-person wording such as "This agent will analyze..." or "The agent is responsible for..." is marked wrong, and so is the first-person "I will analyze...". The second-person rule appears under Tone and Voice in `system-prompt-design.md`, the system prompt guide in the plugin-dev plugin of anthropics/claude-plugins-official.